Kwame, an office manager who handles new starters, keeps a long prompt in a text file. Whenever someone joins, he hunts for the file and pastes the prompt into Claude to get his onboarding checklist.

A skill replaces that text file. In Claude, a skill is a saved set of instructions for one task, and an onboarding checklist is a typical example. To run one, Kwame types / in a chat followed by the skill's name. If he adds the Human Resources plugin, which brings a set of HR skills at once, he can type this in any chat:

```text
/onboarding
```

That skill generates an onboarding checklist and first-week plan for a new hire. If skills are off for him, keeping his message and reusing it remains the way to repeat the request.